Improving Anthropic's safety systems involves analysis whose results can be connected to individual accounts. Only a small number of authorized staff are able to view such results, a limit enforced through strict access controls. The tool behind this work is a safety-focused version of Clio, distinct from the version of Clio that Anthropic runs for research and for aggregate analysis of product usage.